Starting with reasonable default settings and then adjusting them for each role and team once usage data arrives is the pattern recommended for organizations that run Claude Code on Google Cloud. The cycle is continuous, with observed usage feeding back into governance settings. This loop is how the October 27, 2026 claude.com article "Manage costs and demonstrate ROI for Claude Code on Google Cloud" characterizes its three levers of setting guardrails, overseeing spend and attributing value, which it names the control → track → prove framework.